A textless pause in a Claude API stream, followed by summary text, is the expected pattern for Claude Opus 5.6 and Claude Sonnet 5.6 when thinking summaries are requested. These models send a block's summary after its reasoning ends. Progress updates and the other content of the response keep their usual streaming behavior. The setting behind this pattern is `display: "summarized"`, and the delayed summary is carried by `thinking_delta` events.